**Quick sanity check from someone porting a chat app: we disable the input box at `requires_action` and assume the Managed Agents thread sleeps until we've answered all pending calls. Keep that for async tools?**

Drop both parts. In a Claude Managed Agents session with async tools (beta), `requires_action` on an idle event doesn't mean that everything waits for a complete set of answers. The thread can return to `running` when you have answered only some of the calls, or when you have sent nothing at all.

Holding back user input is unnecessary as well. Send the message while calls are open, and the agent can respond before a call's result arrives. Other orders are also correct, so your interface shouldn't rely on the response coming first.